**I'm writing a parser for bucket verification errors from the Claude API's Google-managed project data controls. What shape does each failure have?**

Each item in a storage region's `failed_checks` array is a `BetaGoogleManagedProjectStorageFailedCheck` with three fields:

- `check` names which check failed, such as `label_mismatch` or `grant_mismatch`.
- `message` is a string that says what failed and, where you can fix it, what to change.
- `role` gives the kind of access of the account concerned, such as `ingest`, when the check is about an account that Anthropic uses to reach the bucket. It is `null` otherwise.

The array appears on `pending`, `active` and `failed` regions in the beta Get Google-Managed Project Data Controls response for Claude on Google Cloud's Agent Platform.